Graduate students in a chemistry lab paste citations into a shared reading-list tool. Its Java backend retries whenever Claude's result has no authors or a date written as "spring of last year". The developer would rather state those rules in the data class.

The Claude Java SDK supports this through structured outputs, which constrain Claude's reply to a JSON schema derived from a class. Swagger Core (OpenAPI 3) annotations supply type-specific constraints:

```java
import io.swagger.v3.oas.annotations.media.ArraySchema;
import io.swagger.v3.oas.annotations.media.Schema;

static class Article {

    @ArraySchema(minItems = 1)
    public List<String> authors;

    public String title;

    @Schema(format = "date")
    public String publicationDate;

    public int pageCount;
}
```

`@ArraySchema(minItems = 1)` asks for at least one author, and `@Schema(format = "date")` sets the string's format. Pass `Article.class` to `outputConfig` on a `claude-opus-5-6` request. The SDK's local check rejects unsupported constraint keywords but does not examine their values, so an unsupported format might fail only remotely.